**SOQL aggregates**

The aggregates in Salesforce's SOQL query language are `COUNT()`, `COUNT(field)`, `COUNT_DISTINCT(field)`, `SUM()`, `AVG()`, `MIN()` and `MAX()`. When a query uses `GROUP BY`, the records in the response are of type `AggregateResult`, and their fields are aliased as `expr0`, `expr1` and so on, or by an alias written in the `SELECT` list. Subtotals come from `GROUP BY ROLLUP(...)` or `CUBE(...)`. The Salesforce reference in Anthropic's claude-tag-plugins repository lists this behavior.

```
SELECT Industry, COUNT(Id) FROM Account GROUP BY Industry
```